`httpx_aiohttp` and `httpx-aiohttp` are two spellings of one dependency to look for when upgrading the `anthropic` Python SDK from 0.x to 1.x. It joins the `anthropic` entries in manifests and lockfiles as a pin to examine. If the pin exists only so that `DefaultAioHttpClient()` works, it is removed, because the aiohttp transport ships inside the 1.x SDK.

```bash
rg -n -F "httpx-aiohttp" .
rg -n -F "httpx_aiohttp" .
```